**My mockup in Claude Design is approved. I assume I now screenshot it and paste it into Claude Code to get it built?**

A screenshot isn't necessary, because Claude Design has a direct handoff for the point when a design is ready to become software. Open the menu under the design's name and choose "Hand off to Claude Code." That builds the design in your codebase, and Claude Code continues from the work you already did rather than starting over from a picture of it.